# How to test an agent built with Atlan's Analytics Agent plugin

Analytics Agent, a Claude marketplace plugin from Atlan, builds an agent that answers questions about data. Two of its skills work on measuring whether those answers are right. Both rely on an eval set, which is a list of questions whose answers are already known.

## Step 1: Write the eval set

Ask the plugin to build evals. That request is the job of the `eval-generation` skill, which writes a set of 20 questions that your team already asks and pairs each one with a known answer. The finished set can be kept locally or saved to Atlan Trident.

## Step 2: Ask for an accuracy check

Ask the plugin to test or score accuracy. The `accuracy-check` skill handles that kind of request by testing your agent on an eval set.

## Step 3: Watch for a notice about helper agents

Atlan's listing names two moments at which the plugin can run helper agents in your session: when you start an accuracy check and when you start a build. According to Atlan, the plugin tells you first, so any such notice comes ahead of the helper agents running.

## Step 4: Read the results

The `accuracy-check` skill scores the agent and explains each wrong answer. A run in which the agent misses three questions, for example, gives you the score along with an explanation for each of those three.